Suppose an authorization server is connected to Claude Tag with the bare host `https://auth.example.com` as its **Issuer URL**. That host is now the server's audience, so it can't be registered as a gateway, and the same holds for a server's token endpoint. An admin can either enter the gateway's own host or free the address by clicking **Remove** on the server in the **Authorization servers** table under **Federated agent access**. The clash shows up in the **Connect a gateway** dialog as a message starting "That address is registered by a connected authorization server."